Hobby beekeepers ask a supply shop's chat helper about hive care, and each request carries the same two texts first: the shop's tone guide and a long seasonal handbook. The developer, who calls `claude-opus-5-6` with cURL, wants that unchanging material reused across calls. Her draft adds the reuse flag as a separate array element after the handbook.

Prompt caching in the Claude Messages API takes its block-level marker in a different place. The marker `{"type": "ephemeral"}` is the value of a `cache_control` key, and that key is written inside the content block, beside `type` and `text`. The block to mark is the last one of the stable prefix, meaning the opening part of the prompt that stays the same. Here the handbook ends that prefix:

```json
"system": [
  {"type": "text", "text": "<tone guide...>"},
  {"type": "text", "text": "<seasonal handbook...>", "cache_control": {"type": "ephemeral"}}
]
```